"Do I have to remember a special command, or can I just ask?" Tomás, a new marketing assistant at a bicycle shop, has Anthropic's marketing plugin from the anthropics/knowledge-work-plugins repository installed and wants a first draft of a piece about winter commuting.

Either route works. The plugin's draft-content skill has two triggers: the user runs `/draft-content`, or the user asks to draft, write or create marketing content. The command's argument hint is `<content type and topic>`, which tells Tomás what to type after it:

```
/draft-content blog post about winter commuting
```

A plain request such as "Write a blog post about winter commuting" fits the second trigger, because it asks for marketing content to be written. The plugin is primarily designed for Cowork, Anthropic's agentic desktop application, and it also works in Claude Code.